At a property management firm on a Claude Team plan, leasing agents spend their mornings opening supplier websites, clicking through order pages and pasting what they find into a chat with Claude. Marisol, who owns the firm's Claude organization, wants Claude to work on those websites directly, but she also wants a say in where it goes.

Claude in Chrome fits both wishes. It is a browser extension that allows Claude to read, click and navigate websites on behalf of users, so the agents no longer have to carry page contents over by hand. As an owner of a Team or Enterprise organization, Marisol controls two things: whether the extension is available for her agents to install, and which sites Claude can access through it. Both controls are under Organization settings > Claude in Chrome.